The /signature-request skill in Anthropic's Legal Productivity Plugin works through four steps in order. Step 1 is Accept the Document. Step 2 is the Pre-Signature Checklist, which verifies the document before it is routed. Step 3 is Configure Signing, where signers and signing order are gathered. Step 4 is Route for Signature. The skill is published in the GitHub repository anthropics/knowledge-work-plugins.